**What actually moves the files in a sandbox pod?**

*Curious platform engineer. On self-hosted Claude Managed Agents with Kubernetes sandboxes, what does the copying, and do I have to supply it?*

An extra container in each sandbox pod copies files in and out. It adds 0.5 CPU and 128 MiB of memory to the pod's limits, and you build its image yourself. From the top directory of the archive for your running release, with `$REGISTRY`, `$TAG`, and `$PLATFORM` set as for your other images, run:

```bash
docker buildx build --platform "$PLATFORM" -f kubernetes/filesync/Dockerfile -t "$REGISTRY/cma-filesync:$TAG" --push .
```

Before turning copying on, build all sandbox images with that archive's scripts and `ant` version. With an earlier image, new sandbox pods can't run any session.